**The removal rule for thinking blocks after a history edit**

Manual removal of thinking blocks clears the Claude API's history-editing 400 only if it reaches far enough. The scope depends on the shape of the conversation:

| History | Thinking blocks to strip |
| --- | --- |
| Contains `role: "system"` messages | All |
| Has two same-role messages in a row | All |
| Neither | The block named in the error and every later one |

Deleting the named block alone is insufficient. After stripping, retry once, then change the application so that it stops editing the system prompt, tools or earlier messages.